A board has voted to close a nonprofit's volunteer-scheduling assistant, and the one remaining engineer is writing the shutdown checklist. Partner charities pay for their usage through Linked billing, a beta feature of Claude Platform OAuth.

The first item is a notice to the charities. Deleting the app unlinks every customer, can't be undone, and triggers no email from Anthropic, so the warning has to come from the nonprofit before anything is removed.

The Claude Console then offers two ways to delete. On the app's **Settings** tab, the engineer saves or discards unsaved changes, clicks **Delete app** under **Danger zone**, and confirms with **Delete app**. Alternatively, the app's row menu on the OAuth apps page (https://platform.claude.com/customers/oauth-apps) has a **Delete** entry.